A developer who plans to finish an export by checking "records stored equals records the server reported" will find that the check cannot be built on Anthropic's Compliance API. The server reports no overall figure for a listing and supplies no hash of the result set, so the integration must keep its own evidence that a run covered everything. In concrete terms, responses from the list endpoints have no `total_count` field and carry no checksum.